`BetaPluginVersion` is the object returned by Get Plugin Version in the Plugins API for Claude Enterprise organizations. It describes one version of a Plugin. An example 200 response has `type` set to "plugin_version" along with `id`, `plugin_id`, `display_name`, `description`, `manifest_version`, `release_notes`, `reach`, `components`, `content_scan`, `created_at` and `created_by`. An excerpt of that response:

```json
{
  "id": "pluginver_01KaZmQpRsTuVwXyZ2b4c6d8",
  "display_name": "Code Review Helper",
  "manifest_version": "1.2.0",
  "plugin_id": "plugin_01JyHfbRkZvD1gW7oTqXc3Ne",
  "reach": "contained",
  "type": "plugin_version"
}
```